**Pre-send checklist for a Messages API call that uses a pre-built Agent Skill**

Run through these checks before sending a Claude Messages API request that relies on one of Anthropic's pre-built Agent Skills, which add expertise for jobs such as producing documents. The fragments are arguments to `client.messages.create` in the Python SDK.

- [ ] **Does the model support the code execution tool?** Skills depend on code execution, so `model` must name one that supports it. Anthropic's examples use `claude-opus-5-6`.

- [ ] **Is the Skill in `container`, not in `tools`?** The `skills` list inside `container` determines which Skills Claude can use.

- [ ] **Does the entry have its three fields?** They are `type`, `skill_id` and `version`. A `type` of `"anthropic"` marks the Skill as Anthropic-managed.

```python
container={
    "skills": [{"type": "anthropic", "skill_id": "pptx", "version": "latest"}]
},
```

- [ ] **Is the newest release the one you want?** `"version": "latest"` resolves to the most recently published version of the Skill.

- [ ] **Is code execution enabled?** Listing the Skill is not enough without the tool that runs its code. That tool goes in `tools`:

```python
tools=[{"type": "code_execution_20260521", "name": "code_execution"}],
```

- [ ] **If the tool version differs, is it a current one?** No single version is mandatory. A project already on `code_execution_20250825` meets the Skills requirement, as does any other current version. Take the `type` string from the code execution tool page.

The request is complete when a supporting model, the Skill entry and the code execution tool are all present together.